**Q: We have exactly one remote employee in a state that none of our memos ever mention. What will the employment-legal setup put in the table for that state?**

It writes a note to research the state later. The cold-start-interview skill in claude-for-legal's employment-legal plugin instructs Claude not to invent rules for jurisdictions the user didn't name when it builds the jurisdiction table, which lists special rules and auto-escalation triggers by state or country. The skill's example is a company with one employee in Montana where no memo ever mentioned Montana. Claude notes:

```
[Montana: 1 employee, no history — research on first issue]
```

The note records the headcount and the lack of history, and it defers research until the first issue arises there.